To keep transcripts tidy, a Spanish-tutoring app saves only Claude's final text from each exchange. In one lesson Claude fetched a news story from the web and called the app's vocabulary function in the same turn, and the developer must decide what to send when the student asks a follow-up.

The Claude API expects the whole exchange back in `messages`, in the order it happened, exactly as with any tool-use exchange. That means the first response as an `assistant` message (it holds the `server_tool_use` call), the user message with the `tool_result` blocks, and the second response as another `assistant` message (it holds the fetch result). In Python:

```python
messages = [
    *messages,
    {"role": "assistant", "content": response.content},
    {"role": "user", "content": tool_results},
    {"role": "assistant", "content": continuation.content},
    {"role": "user", "content": "Quiz me on three words from the story."},
]
```